So that a student knows which body of rules governs each practice question, mixed sessions carry the labels `[MBE / UBE default]` and `[CA-specific]`. A mix is produced when the student picks "mixed" or gives no reply after being offered MBE-style federal/majority rule, state-specific essay subjects, or both. That choice goes to candidates with a state-specific exam day (CA, LA, FL state essay, VA, NY Law Exam and others), some of whose sessions lean toward state content. Silent defaults are barred. These instructions to Claude come from `bar-prep-questions` in the Law Student plugin of Anthropic's claude-for-legal repository.